# How to track down missing items after a Claude Desktop zip import

In Claude for Government, you move Claude Desktop data between computers by exporting a zip file on the old one and importing it on the new one. If something seems absent afterward, work through these checks.

1. **Look for archived Cowork tasks.** Tasks you archived on the old computer arrive archived, so the sidebar doesn't list them. Where your Cowork tasks are listed, hover over **Recents**, click the filter icon named **Filter and group recents**, and select **Status > Archived**.
2. **Look for archived Code sessions.** These also keep their archived state. Open the **Code** tab, hover over the heading above the session list, and click the **Group and sort** icon. Click **View all**, then **Archived**.
3. **Rebuild empty artifacts.** The zip file doesn't include the artifacts that Claude made, so opening one in an imported chat or task shows a blank side panel. Ask Claude, in that same chat or task, to make the artifact again.
4. **Add project folders again for Chat.** A folder that the import attached to a project stays unreadable to Claude in Chat until you add it to the project again. Then start a new chat to use the files.
5. **Check local MCP servers.** These are the servers you added under **Settings > Developer**. If they're missing and the final screen of the import says nothing about them, your organization didn't allow them at export time. Once your administrator allows them, restart Claude Desktop on both computers, make a new export, and import that new zip file.